**Getting calls approved without listing them**

To let a scripted Claude Code run proceed without writing allow rules (pre-approved tool calls), have a classifier model review each call instead. The permission mode that does this is `auto`. In the Python Agent SDK, set `permission_mode`:

```python
from claude_agent_sdk import ClaudeAgentOptions

options = ClaudeAgentOptions(permission_mode="auto")
```

The TypeScript Agent SDK spells the option `permissionMode`, as in `const options = { permissionMode: "auto" };`. From a shell, run `claude -p "Run the test suite and fix any failures" --permission-mode auto`. When auto mode isn't available to the session, for example on an unsupported model, Claude Code starts in Manual mode instead.